An IT administrator at a logistics firm is setting up Claude inside Office against the company's own cloud. To save staff a step, she plans to paste an access key onto the end of the address that Office opens.

That address is the manifest URL of Claude for M365, and credentials should stay out of its query string. The add-in normally sends sign-in credentials to the services the sign-in is for, with two exceptions. First, a credential in the manifest URL's query string also reaches Anthropic's server at `pivot.claude.ai` each time the add-in loads, and the server's request logs record it. Second, a Vertex AI sign-in returns Google's one-time authorization code to `pivot.claude.ai` in the query string, where request logs can record it. That code cannot be exchanged for a token without her OAuth client secret, so the secret must stay out of the query string too.